Suppose you hand Claude Code a difficult problem, like searching a codebase for a security vulnerability, and plan to leave Claude to work through it on its own. That is the situation the `max` effort level should be reserved for, effort being the `/effort` setting for how long Claude thinks. Using it on routine work backfires, because overthinking raises the cost while the result may not beat the one you'd get at `high`.